**Check the commands before adding imported local MCP servers**

Imported local MCP servers begin running as soon as you click **Add** in Claude Desktop, so read the commands first and go ahead only when all of them are familiar. You also need the servers' environment variable values at hand, because you type them in again on the new computer. In Claude for Government organizations that allow these servers, the commands and arguments for those set up under **Settings > Developer** come from the export zip file.